**Code review: the front door of a Python webhook handler for self-hosted Managed Agents workers**

In Claude Managed Agents (beta), a self-hosted worker claims queued work items and runs session tool calls on your host. This review covers the verification and filtering part of a handler that starts such a worker, written with the Anthropic Python SDK.

```python
import os
import anthropic
import standardwebhooks

client = anthropic.AsyncAnthropic(auth_token=os.environ["ANTHROPIC_ENVIRONMENT_KEY"])


async def handle(raw: bytes, headers: dict[str, str]) -> tuple[dict[str, str], int]:
    try:
        event = client.beta.webhooks.unwrap(raw.decode(), headers=headers)
    except standardwebhooks.WebhookVerificationError:
        return {"error": "signature verification failed"}, 401
    if event.data.type != "session.status_run_started":
        return {"status": "ignored"}, 200
    ...  # start processing the queue here
```

**Verification comes first, which is correct.** `unwrap` takes the decoded raw body and the request headers. A payload that fails verification raises `WebhookVerificationError`, and the caller gets 401.

**Check the dependency list.** `standardwebhooks` arrives with the `anthropic[webhooks]` extra, so the project should install that extra.

**Check the deployment variables.** Verification relies on the signing key, a `whsec_` value exported on the handler host as `ANTHROPIC_WEBHOOK_SIGNING_KEY`. It is separate from `ANTHROPIC_ENVIRONMENT_KEY`, which authenticates the client through `auth_token`. The host also needs `ANTHROPIC_ENVIRONMENT_ID` for the queue calls.

**The filter is right.** Any verified event of another type receives 200 with the status "ignored". Queue processing therefore begins only on `session.status_run_started`, the same event that the webhook endpoint defined in the Claude Console must listen for.